A startup's lead developer is thinking of borrowing ideas from a Claude Code workflow that Anthropic staff published. Before investing an afternoon, he wants to see where the author admits the weak spots.

In the claude-code-playground repository, the entry README template reserves the heading "Notes / limitations" for that purpose. It asks the author to cover four kinds of caveat:

- known rough edges,
- things that are hard-coded,
- what the author would do differently,
- anything a reader should not rely on.

The heading comes after "Run it" and before "Dependencies". It fits how Anthropic DevRel describes the repository: a playground that is not an official Anthropic product, where nothing is best-practice canon. The developer reads this part of the entry first to learn which values are fixed in the code and which behavior the author warns against depending on.